# Code review: a tool error marked as a failed MCP task

**Context.** A server implements the Model Context Protocol (MCP) Tasks Extension, following SEP-2663 (Final, created 2026-04-27; later protocol changes are covered by the current specification). Under that extension a `tools/call` can become a task, which the client polls through `tasks/get`. In the change under review, a tool that rejects its input leaves the task with this incorrect pair of fields:

```json
"status": "failed",
"result": {
  "content": [{ "type": "text", "text": "Failed to process request: invalid input" }],
  "isError": true
}
```

**Comment 1.** This violates a MUST NOT. The `failed` status cannot represent non-JSON-RPC errors, and a tool result carrying `isError: true` is such an error. An error inside a protocol method's result MUST use `completed`, with the details in `result`. The rule keeps protocol-level faults apart from every other kind.

**Comment 2.** The call succeeded at the protocol level, so the fields should match the SEP's example:

```json
"status": "completed",
"result": {
  "content": [{ "type": "text", "text": "Failed to process request: invalid input" }],
  "isError": true
}
```

**Comment 3.** A simple test settles future cases, because `tasks/get` returns exactly what the underlying request would have returned. A JSON-RPC error goes into `error` with status `failed`. Any result, including one flagged `isError: true`, goes into `result` with status `completed`.

**Comment 4.** Please keep the extension's two reporting mechanisms separate in the handler. Protocol-level issues are answered with standard JSON-RPC errors, whereas errors in executing the underlying request surface through task status.